**GitHub proxy in Claude Code cloud environments**

The GitHub proxy is a dedicated proxy that carries all GitHub operations in Anthropic-hosted Claude Code cloud environments. It keeps your real GitHub credentials outside the session's virtual machine (VM), and it works independently of the environment's network access level. Self-hosted environments differ: their sessions authenticate git operations with credentials that your deployment provides. The options there include credentials minted per session and an opt-in to this same proxy.